Two engineers maintain a workout planner that renders in Claude as an MCP App. Both want Claude to add exercises to the plan on screen. One prefers describing inputs with zod, and the other would sooner write the input description by hand.

The MCP Apps SDK supports both preferences for app tools, the tools that let Claude change what an open MCP App shows. Either way, the code goes in the script of the view, meaning one rendered instance of the app's UI in Claude.

- **With a schema library:** call `app.registerTool`. This needs `@modelcontextprotocol/ext-apps` 1.7.0 or later and a library such as zod 4.2 or later.
- **With hand-written JSON Schema:** set the `onlisttools` and `oncalltool` handlers, and pass `{ tools: { listChanged: true } }` as the second argument to the `App` constructor.

Whichever they choose, app tools aren't available in every organization or conversation.